`get_token()`, called on a `TokenGenerator` from AWS's Python package `token_generator_for_aws_external_anthropic`, returns a short-term API key for Claude Platform on AWS, meaning a time-limited token made from your AWS credentials. The result goes into the `api_key` argument of the beta `AnthropicAWS` client, exactly where a key generated in the AWS Console would go. The client does not renew the token after it expires.

```python
from token_generator_for_aws_external_anthropic import TokenGenerator
from anthropic import AnthropicAWS

token = TokenGenerator(region="us-west-2").get_token()

client = AnthropicAWS(api_key=token, aws_region="us-west-2")
```